**Updating an app before moving to Claude Opus 5.6 or Claude Sonnet 5.6**

Developers who plan to switch an API app to Claude Opus 5.6 or Claude Sonnet 5.6 were told by Anthropic to update the app first and change models afterward. The reason is that on these models, structured outputs stopped guaranteeing that a response will match the schema, meaning the format the developer defined. This advice appeared on Dec 21, 2026, in the claude.com changelog, under the heading "Structured outputs change on Claude Opus 5.6 and Claude Sonnet 5.6".